The continue-scan recipe of the Claude Security plugin for Claude Code, invoked as `/claude-security continue the scan` to resume a scan that stopped, sets a rule for what Claude tells the user on delivery. Every delivery message given under the recipe has to say that the duration includes any time the scan sat stopped.